**How to move from the standalone Claude Science app to Claude Science in Claude**

These steps follow Anthropic's Claude changelog entry of December 2, 2026, and apply to people who already used the standalone app for Claude Science (beta).

1. **Find your deadline.** The entry said existing users could continue with the standalone app, where it was installed, until December 16, 2026. On Enterprise plans the date was January 8, 2027. Once your date has passed, you can use Claude Science when it is available to you in Claude.

2. **Add the Claude Science plugin.** Claude Science is reached inside Claude, on the web and in the Claude desktop app, after you add this plugin.

3. **Locate your earlier work.** Whatever you did in the standalone app remains on the computer or device where you used that app. Your chats, projects, and artifacts will not arrive in Claude by themselves.

4. **Check whether copying is turned on.** Your admin may need to enable it before you can bring anything across.

5. **Pick what to copy.** The selection is yours: you decide which chats, projects, and artifacts from the standalone app go over to Claude.

The last step makes copies. It does not relocate anything, since the originals stay where they are. Someone who copies one project to Claude, for example, still has the original of that project on the device where it was made.